A startup founder named Tomás set up his coding agents like a traditional team: one builds features, a second writes tests, a third reviews. The tests keep missing the point, and the reviews keep questioning choices that had good reasons behind them.

Anthropic's article "Building multi-agent systems: When and how to use them" has a name for his setup: problem-centric decomposition, or dividing work by its type. The article calls it often counterproductive because it creates constant coordination overhead and each handoff loses context. The test-writing agent does not know why certain implementation decisions were made. The code reviewer lacks the context of the exploration and iteration that produced the code.

That accounts for both of Tomás's symptoms. The article's alternative is to divide along context boundaries, grouping work by the information it needs instead of by its type.